# What an Owner controls when members distribute Claude plugins

In a Claude Team or Enterprise organization, members can make plugins and pass them to colleagues, but several switches that decide whether they can belong to an Owner.

The broadest switch covers plugins and skills as a whole. When they're turned off for the organization, **Share** is missing even from a plugin the member made, and sharing stays unavailable until an Owner turns plugins and skills on again.

A narrower switch covers direct sharing, meaning one member giving a plugin to other members by name. It can be off for the organization or for a particular role. An affected member who opens the share dialog reads "Direct sharing is turned off for your organization". That member can still take people off the access list, but adding someone has to wait until an Owner turns sharing on.

Publishing is governed by the **Publishing** setting, which an Owner chooses. A published plugin goes into the organization's library, and an Owner decides who can find and install it there. With the setting at **Off**, the organization takes no plugins from members, so **Publish to org** isn't shown on their plugins. With the setting at **Requires review**, an Owner approves or denies each submission, and the member learns the decision by email. Submitters can't approve their own requests, although a person who can approve what members publish can have their own plugin skip the review.